**Q: I figured the randomization part of a protocol should be as detailed as possible so reviewers can follow every step. Is that what the NIH-FDA clinical trial protocol template wants?**

No. Section 6.3, "Measures to Minimize Bias: Randomization and Blinding," does ask for a description or a table showing how participants will be assigned to study groups, but it sets a limit: the account must not be so specific that blinding or randomization might be compromised. The ratio between intervention and placebo groups, for example, may be stated. On the procedures that minimize bias, the template's instruction is blunt: "DO NOT include details that might compromise these strategies." The template is an asset of the clinical-trial-protocol skill in Anthropic's anthropics/healthcare GitHub repository.